**I figured the latest upload wins for Safety Case responses, so we'd post a placeholder now and refine it after our bucket migration. Any catch?**

Two catches. In Enterprise Frontier Safeguards (beta), the first valid response file that Anthropic reads for a Safety Case is the one that counts, and you can't change it afterward. Replacing the file works only up to that moment, so a valid placeholder could become your final answer.

The migration order matters as well. If you change or remove a workspace's safety data bucket or Case bucket while it has open Safety Cases, Anthropic might not read your response file. Respond to each open Safety Case, wait until they close, and change the bucket after that.